**Response size in Anthropic's connector directory**

Response size is one of the functional quality criteria for an MCP (Model Context Protocol) connector submitted to Anthropic's directory. A tool's response has to be reasonably sized for the task at hand. The standard example of a violation is returning a full database dump when a summary was requested. What counts as reasonable is measured against the task that the tool was called to do.